**Q: No alert, no warning, yet none of our scheduled agents has run since we plugged our in-house authorization service into self-hosted Claude Managed Agents. Is this a bug?**

It's expected behavior. Scheduled deployments, the feature that starts an agent session at set times, aren't available on a self-hosted server where your own authorization service takes the place of the built-in roles. Any that existed before the switch stop running, and nothing alerts you when they do, which explains the silence.

For as long as you use your own authorization service, move the timing outside the server. Have a scheduler such as cron start each session at the times that the scheduled deployments used to cover.